A museum's audio guide team generates exhibit descriptions with a one-line prompt written for Claude Haiku 3: "Describe this object." After switching to Claude Haiku 5.5, the curators find the text shorter and more direct than the storytelling they want.

Claude 4 and later models, Claude Haiku 5.5 among them, have a more concise, direct communication style, and they need explicit direction. A prompt written for Claude Haiku 3.5 or Claude Haiku 3 should therefore be reviewed during migration to check that it states what the output should be.

The developer rewrites the prompt to spell out the requirements: "Write three paragraphs to be read aloud. Use a warm, narrative tone, cover the object's origin and use, and end with a detail visitors can look for." Anthropic's guides Prompting Claude Haiku 5.5 and Prompting best practices are the references for this review.